**No events from Cowork cloud sessions despite a valid collector**

An OpenTelemetry collector can be publicly reachable, on port 443, with an `https://` URL, and still get no monitoring events from Cowork sessions that run in the cloud. One cause to check is how the organization's encryption keys are managed. Cloud sessions export no events at all when customer-managed encryption keys, known as CMEK, are in use.